**Q: We like `fallbacks: "default"` for server-side fallback on the Claude API because it's one line. Where do I say that the fallback should run at standard speed rather than in fast mode?**

There is no place for it with that setting. When a request uses `fallbacks: "default"`, no fallback entry can set `speed`. The attempts follow the general rule: an attempt runs fast if the request sets `speed: "fast"`, you have fast mode on that model, and its fast mode rate limit isn't reached. Otherwise it runs at standard speed.

To control the speed of fallback attempts, name the fallback models yourself. Each named entry can then carry a `speed` value, such as `"standard"` to keep that attempt at standard speed or `"fast"` to make it fast only.